Someone new to an insurer's correspondence team has three cases on her desk: one approved, one turned down and one waiting on more paperwork. She asks a colleague what each outcome is supposed to spell out.

The prior-auth-review-skill in Anthropic's anthropics/healthcare repository answers this in Subskill 2, Decision & Notification, where Claude generates different content for each type of prior authorization decision. An approval includes an authorization number, validity dates and limitations. A denial includes the specific reasons, policy references and appeal rights. A pend, which is the case waiting on paperwork, includes documentation requests and a submission deadline.

After producing this content, the same stage creates the provider notification letter at `outputs/notification_letter.txt` and documents the audit trail.